Someone on a campus who is deciding which Claude Academy course to open first has three suggested options. An instructor working on course design fits AI Fluency for educators, a student fits AI Fluency for students, and a person who wants to learn Claude for everyday work fits Claude 101. These three courses form the "Start here" group of the Claude for higher education collection.